Does the job need the web? That question decides whether a Claude Managed Agents (beta) agent should have its web tools on; when the answer is no, they stay off. Rust code disables them one at a time, using `BetaManagedAgentsWebSearchToolConfigParams` for web search and `BetaManagedAgentsWebFetchToolConfigParams` for web fetch. Each config is marked `.enabled(false)` and registered on the agent toolset through `.add_config(...)`.

```rust
let no_search = BetaManagedAgentsWebSearchToolConfigParams::new().enabled(false);
let no_fetch = BetaManagedAgentsWebFetchToolConfigParams::new().enabled(false);
let toolset = BetaManagedAgentsAgentToolset20260401Params::new()
    .add_config(no_search)
    .add_config(no_fetch);
```